Can one extra line be added on top of the built-in prompt that the Claude Messages API uses when it summarizes a long conversation? Under the threshold compaction beta (header `compact-2026-01-12`), supplying any custom text swaps out the built-in prompt completely, so the one line would become the entire prompt. The field that carries such text is `instructions` on the `compact_20260112` edit, capitalized as `Instructions` in C# and Go. For a refactoring agent it might read:

```json
{"type": "compact_20260112", "instructions": "Focus on preserving code snippets, variable names, and technical decisions."}
```